While adding a "monthly budget used up" screen to a C# golf-course booking assistant, a developer searches `Anthropic.Exceptions` for a spend-cap class and finds nothing.

Some Claude API errors carry an error code that names one specific cause, and the SDKs give each code its own class. For the spend cap these are `anthropic.EnforcedSpendLimitReachedError` in Python, `Anthropic.EnforcedSpendLimitReachedError` in TypeScript, and `Anthropic.Models.AnthropicEnforcedSpendLimitReachedException` in C#. The C# one sits in `Anthropic.Models`, which explains the empty search.

Order matters because a class also catches its subclasses. `RateLimitError` in Python and TypeScript, and `AnthropicRateLimitException` in C#, match the spend-cap class too, so the narrower one comes first. The Messages API adds this code; Claude Managed Agents does not.

```csharp
try { await AnswerGolfer(); } // the app's Messages API call
catch (Anthropic.Models.AnthropicEnforcedSpendLimitReachedException) { /* spend cap */ }
catch (Anthropic.Exceptions.AnthropicRateLimitException) { /* other 429 */ }
```